The Zoom Whiteboard MCP tool surface, as listed in the `zoom-mcp/whiteboard` skill of the partner-built Zoom plugin for Claude, consists of eight tools:

```text
list_whiteboards
get_a_whiteboard
create_a_whiteboard
create_a_whiteboard_by_script
create_a_whiteboard_for_brainstorming
create_a_whiteboard_for_meeting_summary
create_a_whiteboard_for_strategy_analysis
update_a_whiteboard_metadata
```

The skill calls this the current tool surface. It also notes that some MCP clients namespace server tools in their UI, and it says to treat the raw tool names shown above as authoritative.